On a work computer, `claude` may be missing from a new terminal even though Claude Code installed successfully. Three signs show that the installer did not touch PATH. On Windows, `USERDOMAIN` differs from `COMPUTERNAME`, which marks a Windows work account. On macOS, `/Library/Managed Preferences` holds a `.plist` for a non-Apple app, which marks a company Mac. Or your organization's managed settings apply on the machine. In each case, add `~/.local/bin` (macOS/Linux) or `%USERPROFILE%\.local\bin` (Windows) to PATH by hand.